**Splitting a sandbox job across two Claude API calls (Python)**

Sometimes one request should save data in Anthropic's sandbox and a separate request should work on it. Resending the first conversation is unnecessary. Both calls declare the code execution tool, here `code_execution_20250825`, and the second call names the first call's container through `container=response1.container.id`. If that container has expired (30 days after creation), the request returns an error; sending it again without `container` gives a new container.

```python
client = anthropic.Anthropic()
tools = [{"type": "code_execution_20250825", "name": "code_execution"}]

response1 = client.messages.create(
    model="claude-opus-5-6",
    max_tokens=4096,
    messages=[{"role": "user", "content": "Save a random number to '/tmp/number.txt'"}],
    tools=tools,
)

response2 = client.messages.create(
    container=response1.container.id,
    model="claude-opus-5-6",
    max_tokens=4096,
    messages=[{"role": "user", "content": "Square the number in '/tmp/number.txt'"}],
    tools=tools,
)

print(response2.to_json())
```